Sofia, a technical writer, is preparing a talk on interactive screens in Model Context Protocol (MCP) applications and wants to credit whoever tried the idea before it was standardized.

MCP-UI belongs in her history. SEP-1865 (created 2025-11-21), the proposal for the MCP Apps extension, described MCP-UI as having demonstrated the viability and value of MCP apps built on UI resources, and as a community playground for the UI spec and SDK. With its community, MCP-UI developed the bi-directional communication model and the HTML, external URL and remote DOM content types. The proposal named Postman, HuggingFace, Shopify, Goose and ElevenLabs among its adopters.

She should keep the two apart on her slides. MCP-UI is the community project, while MCP Apps is the optional standard extension, whose initial specification focuses on HTML (`text/html;profile=mcp-app`). SEP-1865 is a historical record and omits later protocol changes.